**Where does the prompt go in a Managed Agents `agent.md`?**

I assumed the instructions would be one more YAML key beside the model. Am I wrong?

**Answer:** In the Field monitor quickstart for Claude Managed Agents, the instructions are the markdown body of the file, written below the frontmatter. Frontmatter is the YAML block between two `---` lines at the top, and here it holds `name`, `description`, `model`, `mcp_servers`, `tools` and `metadata`. This shortened version omits the last three keys and most of the instructions:

```markdown
---
name: Field monitor
description: Scans software blogs for a topic and writes a weekly what-changed brief.
model:
  id: claude-opus-5-6
  effort: low
---

You track a fast-moving technical field.
```

Configuration sits above the closing `---`, and the prose that directs the agent sits below it.